Noor sends routine cleanup jobs to Claude Code sessions that run in the background. Since she turned on `permissions.blockWritesOutsideWorkingDirectories`, those jobs can't change any files in her main checkout.

Two behaviors combine here. Claude Code refuses a background session's edits in the main checkout until the session calls `EnterWorktree`, the tool that moves Claude into a git worktree (a separate working directory with its own files and branch). With that key on, the session doesn't have the tool.

Any one of three options lets the session edit:

- Start it in a worktree with `claude --bg --worktree`.
- Set `worktree.bgIsolation` to `"none"`.
- Have Claude edit in a worktree made with `git worktree add`, located under the directory the session started in.

Noor chooses the first:

```bash
claude --bg --worktree
```